**Q: Our service token is a JWT where only one claim is secret. Can Claude Code hide that claim from sandboxed commands and leave the others alone?**

That is the job of `maskClaims`, a field on `mask` entries in `sandbox.credentials.envVars`. It is an array holding at least one claim name, and it works only alongside `decode`. Claude Code masks the named top-level claims in the token's payload and rebuilds the JSON Web Token around the changed payload, which leaves the other claims readable.

```json
{
  "name": "SERVICE_JWT",
  "mode": "mask",
  "decode": "jwt",
  "maskClaims": ["api_key"]
}
```

Here, only `api_key` is hidden. Check your spelling and remember that only top-level claims count: if none of the names you listed matches a claim, the variable passes through unmasked with a warning.